A tutoring marketplace is shutting down its experiments workspace on Claude Platform. One pipeline's keyless access covers both that workspace and production, and the developer wants to drop the first while keeping the second.

That access is a Workload Identity Federation (WIF) federation rule, which lets tokens from an identity provider act as a service account. Where a rule can mint tokens is first decided at creation: the request needs either `workspace_id` or `applies_to_all_workspaces: true`. Afterwards, the Claude Admin API manages the set through a subresource:

```
GET    /v1/organizations/federation_rules/{rule_id}/workspaces
POST   /v1/organizations/federation_rules/{rule_id}/workspaces
DELETE /v1/organizations/federation_rules/{rule_id}/workspaces/{workspace_id}
```

The developer calls `GET` to see the current workspaces, then `DELETE` with the experiments workspace's ID. `POST` adds a workspace later. These calls need an `org:admin` OAuth token, since Admin API keys are not accepted.